**Five agents, one pool of money**

If a coordinator and four subagents run in one Claude Managed Agents (beta) session, all five threads spend against the same session budget. None of them has a separate allowance, and the platform offers no cap at the thread level. As the pool reaches its limit, the threads do not halt in unison: one can be paused while a sibling completes its in-flight request. Each paused thread reports `stop_reason: budget_reached`.